The Abacum plugin for Claude, according to its Claude marketplace listing, gives Claude governed access to a company's actuals, budgets, forecasts and scenarios. That access also covers the model logic behind every number. The listing states one limit on scope: Claude can only reach what the person's own Abacum user can see in the business planning platform.